# Checklist for the team that runs the collector for Claude Desktop on 3P

Claude Desktop on third-party (3P) exports telemetry to an OpenTelemetry collector that your organization operates. Agree on these points with whoever sets the app's configuration keys.

**Receiver**

- Publish the address of the OTLP/HTTP receiver, conventionally port 4318, as the value for `otlpEndpoint`.
- Ask for `otlpProtocol` to be `http/protobuf`. This is the default of the three options (the others are `http/json` and `grpc`), and together with the HTTP receiver it lets a single collector take the Claude tab, Code session, and app streams.

**Capacity**

- Ask whether `otlpAttrMaxChars`, the content length limit, will go above its default of 61,440 characters. An administrator who wants complete request and response bodies sets it a little higher than the biggest `body_length` among events whose `body_truncated` is `"true"`.
- Before that change ships, confirm that the collector's request size limit is a few multiples of the longest body, since a request may bundle several of them. Leave room for the difference in units: the collector's limit is in bytes, the key is in characters, and some characters need more than one byte.
- Confirm that the backend will accept attribute values that long.

**Correlation**

- When `otlpTracesEnabled` is `true`, join events to traces on `trace_id` and `span_id`.
- Don't plan the same join for metrics, which lack trace context. Use `session.id` to connect a metric to its session.
- Treat the span layout as subject to change. Trace export is built on Claude Code's session-tracing beta, and spans may be restructured during the beta.